**Worked example: reconciling production against the ERP**

This hypothetical run shows how a skill in Anthropic's Claude for Manufacturing plugin is told to behave under the shared guidance file `shared/absent-is-not-zero.md`. The task is to compare production work orders with the plant's ERP, its enterprise resource planning system.

The skill begins with date windows. The production export covers 1–31 August and the ERP pull covers 1 August–3 September. Joining across the part that does not overlap would invent mismatches. The guidance puts this check first because it accounts for most large mismatch counts.

Next comes the total. Suppose the ERP call was paginated. Such a call, like any constrained one, describes its own slice and never the whole, so the skill either takes the total from an unconstrained source or labels it partial. Suppose the payload also carries a summary beside the rows it was computed from. The skill adds up the rows, because "A summary is a convenience, not a source."

Before summing, it looks for the unit-of-measure column. If some rows count each and others count boxes of twelve, it flags the mismatch and does not silently add across them. Inches against millimetres and pounds against kilograms get the same treatment, since nothing in plant data announces that units differ.

Two conflicts then turn up. One production work order appears twice with different quantities. The skill surfaces both entries as a finding, because a duplicate key is never resolved silently. Two counts also disagree by an order of magnitude. The guidance does not accept that as rounding error, since one of the counts is measuring something else, so the output says which count was used and why.